A `role: "system"` entry in the Claude API `messages` list, called a mid-conversation system message and accepted only by supporting models, has placement rules on both sides. Before it must come a user message, or an `assistant` message that ends in server-tool use. After it must come either nothing, because it is the final entry, or an `assistant` turn. It can never be `messages[0]`. This ordering is valid:

```python
messages = [
    {"role": "user", "content": user_message},
    {"role": "system", "content": "Terse mode enabled - keep responses under 40 words."},
]
```